**Q: I'm making the base URL a config value in our Safety Cases client. What should it be per platform? Surely not `api.anthropic.com` everywhere?**

Right, it differs. For the beta Safety Cases API, pair each platform's base URL with that platform's credentials:

| Platform | Base URL |
| --- | --- |
| Claude Platform, with Claude API credentials | `https://api.anthropic.com` |
| Claude Platform on AWS | Any region's base URL |
| Claude Models on Google Cloud (Anthropic managed) | The base URL without the workspace |

On AWS, one regional value is enough, because each region's base URL returns the Safety Cases of every region. On Google Cloud, append the API's path, such as `/v1/compliance/review/cases`, to the workspace-free base URL. Sample code written for `https://api.anthropic.com` needs both the URL and the credentials replaced before it runs on AWS or Google Cloud.